**An eye icon still appears for an SSH or WSL HTML file**

If an HTML file from an SSH or WSL session shows as a page, or keeps its eye icon (**Preview**) a few seconds after you open it from the file tree, scripts are still running in that pane of Claude Desktop's Code tab. With scripts off, **Preview** would be gone. Update Desktop if it is older than v7.37095.0, the minimum version for the file pane. Also confirm the key's location and that it holds the JSON Boolean `true`. This test under **Files**, done after a restart, shows whether the `disableRemotePreviewScripts` managed setting took effect.